Spend, attributed sales, ROAS (return on ad spend) and ACoS (advertising cost of sales) are the figures an advertiser can have reported from Claude for retail media on Walmart Connect and Amazon Ads. These four metrics are the ones named in the claude.com marketplace listing of the plugin that provides this reporting, which is called Adspirer Retail Ads.